An `email_address` that is present on the actor but never filled in is expected for one kind of performer in the Claude Compliance API Activity Feed. Anthropic operators have no individual email representation there, so the field stays `null` on every such activity and exists to mirror the shape of `user_actor`. These activities are ones where Anthropic itself acted on the organization, internal tooling being one route, and their `actor.type` is `anthropic_actor`.